# Two model decisions at Doctolib, compared

Doctolib, the European healthcare platform, made two separate choices about models in its use of Claude Code, according to Anthropic's case study. One concerned the team's default configuration, and the other concerned its remote coding agents.

**The default configuration.** Doctolib does not treat this setting as fixed and reconsiders it as new models arrive. The evidence reported for it is an engineer's judgment. Staff Engineer Nicolas Klarman said, "The Opus plan mode currently brings the best setup possible between quality of results and cost optimization." His word "currently" ties that assessment to the time he gave it.

**The model behind the remote agents.** The case study calls this the bigger decision. Doctolib's remote agents are its own coding agents, which run Claude Code in headless mode through GitHub Actions. They operate as one connected system instead of a collection of single-purpose bots. Given a ticket, they produce a code change, update the pull request, address review comments and perform a full check after the code reaches production. Code review, risk assessment, documentation and bug resolution all fall within their scope. Staff Product Manager Jean-Claude Kuo said of the agents' tasks, "the quality of the final result is not negotiable."

Here the evidence was experimental. The team ran A/B tests across a set of real tasks, with these results:

| | Sonnet 5.0 | Claude Opus 5.5 |
|---|---|---|
| Role before the tests | Default for the agents | Candidate |
| Results in Doctolib's tests | Baseline | Clearly better |
| Cost per pull request | Baseline | 2.5 times lower |

Doctolib then switched the agents' default to Opus 5.5 and came to favor that model for high-impact tasks.